To archive a Claude Managed Agents vault from Go, a program needs the vault's ID, which is available as `vault.ID` on the value returned by `client.Beta.Vaults.New`. A vault is the object that keeps MCP server credentials for sessions. The ID follows the context, an empty `anthropic.BetaVaultArchiveParams{}` comes last, and the call in the SDK's `Beta` namespace is `client.Beta.Vaults.Archive`.

```go
if _, err := client.Beta.Vaults.Archive(ctx, vault.ID, anthropic.BetaVaultArchiveParams{}); err != nil {
    panic(err)
}
```